Pottery studios send 1500x1000 kiln-shelf photos to an inventory app, where a standard-tier Claude model (any model other than Claude 4.7 and later) locates each pot. The developer wants one number that says how "big" a photo is to the Claude API, and has been using the longest side.

The better number is the visual-token cost:

```python
import math

tokens = math.ceil(1500 / 28) * math.ceil(1000 / 28)  # 54 * 36 = 1944
```

Claude resizes an image to the largest aspect-preserving size that fits both an edge limit and a token limit. For most photos and screenshots the token limit decides. Here 1500 px is under the standard tier's 1568 px edge, but 1944 tokens is over its 1568-token cap, so the photo is downscaled. On Claude 4.7 and later, with 2576 px and 4784 tokens, the same photo would not be resized.